**Q: Our retry loop keeps hammering a `529` on requests that write data. We run self-hosted Claude Managed Agents under Docker Compose. Should we just lengthen the backoff?**

Look at the disk before you touch the backoff. In a Docker Compose install, the database and the session volumes sit on the same Docker disk, so sessions that write a lot of files can leave the database without room. When the requests returning `529` are ones that write data, check disk usage right away. On Linux:

```bash
df -h
```

If Docker's disk is full, start freeing space, because PostgreSQL can stop within minutes. If there is free space, your server might be under load, and retrying the request is the right response.